**Self-test: CMEK and search for Claude Enterprise administrators**

These questions assume a Claude Enterprise organization that uses a customer-managed encryption key (CMEK), an encryption key that the organization controls. Answer each one before you read the response.

**1. You add the key at 10:00. Is a chat created at 10:05 certain to be indexed under it?**

No. The key can take up to a day to take effect. Indexing under your key applies to chats and project files that are added or updated once it has taken effect.

**2. Name the two kinds of recently added content that might be missing from search, and say when they stop being missing.**

The first is content added on the day the key was added. The second applies only if the key was added before December 10, 2026: content added between key setup and that date. Either kind might stay out of results until it is next updated.

**3. A member remembers a sentence from a Cowork session that ran in the cloud. Will searching for the sentence locate the session?**

It will only if the words match the session's title. Cowork sessions in the cloud aren't indexed, so the title is all that search matches.

**4. Which mobile app versions keep chat search terms out of the request URL?**

Claude for iOS needs version 1.260916 or later, and Claude for Android needs version 1.261123 or later. The URL matters because terms sent there might be recorded in logs outside your key.